**`unknown_error` on a deployment run**

`unknown_error` is the fallback variant among the error types of a Managed Agents deployment run (beta, Claude API). It means that an unknown or unexpected error caused the run to fail. Clients that meet a new error type they do not recognize can match on the `message` field alone.

```json
"error": {
  "type": "unknown_error",
  "message": "message"
}
```